After updating Claude Code, a tinkerer who customizes its behavior finds that every single edit in his session's mods folder stops for approval. Some extra prompts he could accept, but one for each change makes him suspect something in the folder is wrong.

Part of this is intended. Claude Code 2.1.326 changed edits in a session's mods folder to ask more often, and it changed sandboxed commands to write to fewer folders. Seeing more approval requests there than on earlier versions is the new behavior.

Being asked on every edit has a specific remedy, though. If every edit asks, remove any link in the mods folder that points to an unreadable path or to a network path. He should look through the folder for links, check where each one leads, and delete any that lead to either kind of location.